**Q: Fetched a Notion page by ID. Got properties, no content. Why?**

That is the expected behavior of `GET /pages/{id}`. As the notion-api skill in Anthropic's claude-tag-plugins repository describes the Notion API, this endpoint returns the page's metadata and its properties, and it does not return the body. The body has to be read through block children, which are listed with `GET /blocks/{id}/children`.

When you need only some of the properties, the page endpoint accepts the query parameter `filter_properties`. Repeat it to select the subset of properties that you want back.